Two checks come up before adopting `role: "system"` entries inside a Claude Messages API `messages` array: data handling and model support. For data handling, both HIPAA readiness and zero data retention eligibility apply, though the latter has restrictions for Covered Models. For support, not every Claude model accepts these entries; with an unsupported model, the options are migrating to a supported one or using the top-level `system` field. The feature in question is named mid-conversation system messages.